**Q: If I copy `CommandHandler::OnCommandReceived` from the Zoom plugin's Windows Video SDK example, it already guards against null pointers before my handler runs, yes?**

Yes. In that example, part of Anthropic's knowledge-work-plugins repository, `OnCommandReceived` returns at once if either the sender or the command is null. Otherwise it converts the `const zchar_t*` command to a `std::wstring`, logs it together with `sender->getUserName()`, and then calls the registered message handler, `m_callback`, only if one has been set through `SetMessageHandler`.

```cpp
void CommandHandler::OnCommandReceived(IZoomVideoSDKUser* sender, const zchar_t* command) {
    if (!sender || !command) return;

    std::wstring cmdStr(command);
    std::wcout << L"Command from " << sender->getUserName()
               << L": " << cmdStr << std::endl;

    // Call user handler if set
    if (m_callback) {
        m_callback(sender, cmdStr);
    }
}
```